**Q: In the Zoom Video SDK on Windows, I figured `ZoomVideoSDKVideoAspect_FullFilled` means the full picture is always shown with nothing cut off. Is that what it does?**

No. The Zoom plugin for Claude, in Anthropic's knowledge-work-plugins repository, describes `ZoomVideoSDKVideoAspect_FullFilled` as filling the window, which may crop the edges. It is one of four aspect options for `subscribeWithView`, the Canvas API call that has the SDK render video into your window. `ZoomVideoSDKVideoAspect_PanAndScan` also fills the window, using a smart crop. To keep the whole picture, choose `ZoomVideoSDKVideoAspect_Original`, which letterboxes or pillarboxes with no cropping, or `ZoomVideoSDKVideoAspect_LetterBox`, which shows the full video with black bars.

```cpp
canvas->subscribeWithView(hwnd,
    ZoomVideoSDKVideoAspect_LetterBox,
    ZoomVideoSDKResolution_Auto);
```